**I'm adding a startup check to our Compliance API client. Which key prefixes should it allow?**

Allow two. For key-based calls, the Compliance API takes a Compliance Access Key, which begins `sk-ant-api01-`, or a Console Admin API key, which begins `sk-ant-admin01-`. Either one travels in the `x-api-key` header:

```text
GET /v1/compliance/activities
x-api-key: sk-ant-admin01-...
```

The check is worth having, since a missing key or one of another type usually produces a bare 404 `Not found`, and the cure is to verify that header and prefix. Skip the check for requests that don't use keys: flagged message reads send an access token, while Claude Platform on AWS and Claude Models on Google Cloud (Anthropic managed) use the platform's credentials.